**Availability of OpenTelemetry monitoring for Claude Cowork**

OpenTelemetry monitoring for Claude Cowork, which streams Cowork events to an organization's observability tools, is offered on Team and Enterprise plans. It covers two kinds of session: those that run in the cloud (on desktop, web, and mobile) and local desktop sessions. Each kind has its own minimum version. Cloud sessions need Claude Desktop 1.22209.3 or later, while local desktop sessions need Claude Desktop 1.1.4173 or later.